Every check on Hannah's online shop runs through the whole application from start to finish, and the suite is slow. As the QA lead, she wants to know what mix of checks would be healthier.

The testing-strategy skill in Anthropic's Engineering plugin answers with a testing pyramid of three levels. Unit tests form the base, and the skill describes them as many, fast and focused. Integration tests sit in the middle, with some of them running at medium speed. End-to-end (E2E) tests are at the top, where they are few, slow and high in confidence. The shape serves the skill's aim of balancing coverage, speed and maintenance. Measured against it, Hannah's suite is top-heavy: she would keep a few E2E tests for the confidence they give, add some integration tests, and move most checking into unit tests.